Labor hours on a quote must not be drawn from a routing written for a revision that has since been replaced. Such a routing still appears, marked as superseded, but no price is built on it, because it does not count as an estimate at all. This treatment of superseded routings is part of the labor rules in the cost buildup of `quote-build`, a skill in Anthropic's Claude for Manufacturing plugin.